A product manager at a small consultancy wants her AI assistant to look things up in the team's Zoom meetings, and she asks an engineer whether someone has to build a custom bridge between the two systems first.

The engineer points her to the Zoom plugin, a partner-built Claude plugin kept in the anthropics/knowledge-work-plugins repository on GitHub. Its zoom-mcp skill describes the Model Context Protocol (MCP) as a standard for how AI systems connect to external tools and data sources. Zoom, according to the plugin, exposes hosted MCP surfaces, which clients can discover and call over MCP. The plugin lists a Zoom MCP surface and a Whiteboard MCP surface, both under `mcp-us.zoom.us`. So the connection runs over a shared protocol: an MCP client points at one of Zoom's hosted URLs, discovers the tools offered there, and calls them.